**Built-in guard for Claude Code mods**

The built-in guard is the part of Claude Code that can refuse a mod, which is code a plugin adds to Claude Code through a hooks module. A refusal can cover the whole mod or something narrower: one of the answers the mod gives, or one of the calls it makes. Some guard messages, though not all, include the name of the option that your organization's administrator sets to change the rule, such as `allowManagedModsOnly` or `allowModsToOverrideDenyRules` in parentheses.